A freelance event organizer is drafting sponsor emails with Claude and keeps switching to another browser tab to hunt for the right people's contact details. She wants the address and phone number to appear in the same chat where she is writing.

RocketReach is a connector listed in the Claude marketplace for this job. A connector links Claude to an outside service, and this one lets users find verified work emails, phone numbers and company data without leaving the conversation with Claude. Its tagline reads "Verified work emails and phones from 700M+ contacts." To set it up, she opens the RocketReach listing in the marketplace and selects "Add to Claude." The contact lookup and the email drafting can then happen in one conversation.